A high school teacher in Jakarta notices that his morning brief ranked a newsletter above a parent's request for a meeting. He starts taking screenshots and searching the web for a bug form. With Claude Duet, the waitlisted research preview for Pro, Max, and Ultra plans, the chat he already has open is the reporting channel.

He tells Claude Duet in plain words what happened, for example: "Please report this: today's brief put a newsletter first and missed a parent's meeting request." Claude Duet passes the report to Anthropic's team. The same route serves for general feedback as well as for issues, so an opinion about how the brief is organized can be sent from the chat too.